`alwaysLoad: true` is the MCP (Model Context Protocol) server setting that makes an exception to a cloud session improvement in Claude Code 2.1.304 (October 19, 2026). That release stopped a new conversation's first turn from waiting for the local (stdio) MCP servers of plugins synced from claude.ai. The wait still happens when a server sets this value:

```
alwaysLoad: true
```